Lena inherits a teammate's project and a Claude Code setup she did not build. In her first hour she has four questions: what she can type here at all, which hooks are configured, whether her editor is connected, and where the keyboard shortcuts are defined.

Claude Code has a short built-in command for each, typed at the start of a message inside the session:

- `/help` shows help and the available commands.
- `/hooks` shows the hook configurations.
- `/ide` manages IDE integrations and shows their status.
- `/keybindings` opens her keyboard shortcuts file.

She begins with `/help` to get her bearings, then runs `/hooks` to view what is configured. When she wants to know the state of her editor integration, she runs `/ide`. To see her shortcuts, `/keybindings` takes her to the file without a search through folders.